**Worked example: taking a Putnam problem through the math-olympiad plugin**

Suppose a student wants a checked, typeset proof of a Putnam competition problem and decides to try math-olympiad, Anthropic's Claude Code plugin for competition mathematics. The student has read the validation results in the plugin's README, which reports 17/18 IMO (International Mathematical Olympiad) and Putnam 2025 problems solved, 2 novel proofs found and 0 false positives.

First comes installation from the `claude-plugins-official` marketplace:

```
/plugin install math-olympiad@claude-plugins-official
```

Next is the request. The documented prompt form is this one:

```
> Solve this IMO problem: [statement]
```

Because the student's problem is from the Putnam, the prompt names that competition instead. "Putnam" is among the terms that trigger the plugin's skill automatically, along with "IMO", "olympiad" and "verify this proof".

Once a proof exists, it faces pattern-armed adversarial checks, which are specific challenges used in place of the question "is this correct?". The verifier may follow the instruction "extract the general lemma, find a 2×2 counterexample". It may also ask "does this accidentally prove RH?", with RH standing for the Riemann hypothesis.

If the proof passes verification, the plugin's presentation pass then turns it into clean LaTeX/PDF, which is the typeset result that the student wanted. The order matters to what the student receives, because the presentation pass produces its output after verification passes.